**Worked example: three Claude users and one coupon**

Priya, Tomás and Wen each want to use a coupon on a paid Claude plan. None of them can, and the reasons differ.

**Priya pays for Claude today.** When she applies the coupon she sees "This promotion is not available for your account." The message signals that the account is ineligible because its owner is either a current paid subscriber or a former one. Priya is in the first group: her subscription is active, so the offer is closed to her.

**Tomás used to pay for Claude.** He has no subscription at the moment and expects the coupon to work, but the same message appears. He is in the second group. An earlier period as a paid subscriber is enough to produce the error, regardless of the fact that he isn't paying now.

**Wen subscribes through the App Store on an iPhone.** At this time, people who subscribe through an App Store can't use Claude promotions, and the outcome would be identical if Wen subscribed on Android. Wen asks how to get a direct subscription instead of the App Store one. The route is to cancel the App Store subscription, let the current term run out, and then resubscribe directly.